Consider a Claude Enterprise MCP tunnel installed with Helm, with the chart's egress policy in use and an MCP server in the release's own namespace. A default rule allows pods there, but only until one server is listed. Adding `{cidr: 10.0.12.7/32, port: 9000}` ends that rule, so the server in the release's namespace needs its own entry too, in either the `cidr` and `port` form or a form like `{labels: {app: docs-mcp}, namespace: docs, port: 8080}`. These entries live in `networkPolicy.egress.mcpServers`. Installs that don't use the policy omit `networkPolicy`.